An Owner at a design agency finds an abandoned client pitch in what Claude remembers for a Slack channel. She deletes the memory file and assumes that the thread where the pitch was discussed is gone from Claude's side as well.

It isn't. Claude Tag, Claude working in Slack on Team and Enterprise plans, retains two things: channel memory and session transcripts. Deleting a memory file doesn't delete transcripts, and there is no control that deletes a single thread's transcript. The deletion controls are larger: removing the channel's scope deletes that channel's transcripts, memory, routines and published artifacts, and disconnecting the workspace deletes the whole workspace's Claude Tag data.

Because cleanup can't target one thread, admins should treat what Claude can reach as the boundary to design, deciding which channels Claude Tag joins and which tools it connects to.